While drafting usage rules for a Claude Desktop rollout, an administrator named Tunde sees that HIPAA readiness is enabled and assumes that Anthropic's health-data agreement therefore extends to the desktop sessions. His deployment of Claude Desktop on 3P (the desktop app configured for third-party inference) uses Claude Models on Google Cloud (Anthropic managed), the Claude API operated by Anthropic and billed through Google Cloud.

The assumption is wrong. Anthropic's BAA (Business Associate Agreement) doesn't cover Claude Desktop on Claude Models on Google Cloud (Anthropic managed), even with HIPAA readiness enabled. Switching the app to Claude Platform on AWS would not change the answer, because the BAA doesn't cover Claude Desktop on that provider either.

Tunde's rules should say that PHI (protected health information) stays out of every Claude Desktop session that uses Claude Models on Google Cloud (Anthropic managed) or Claude Platform on AWS.